The `matter-workspace` skill in Anthropic's claude-for-legal product-legal plugin tells Claude to begin by reading the practice-level configuration file and checking its `## Matter workspaces` section:

```
~/.claude/plugins/config/claude-for-legal/product-legal/CLAUDE.md
```

If `Enabled` is `✗`, the skill does not run. Claude is told not to raise an error, because the disabled state is the expected one for in-house users. Instead, it is to explain that matter workspaces are off and suggest that anyone who actually works across multiple clients re-run `/product-legal:cold-start-interview --redo` and select a private-practice setting.